Chronograph connector for Claude: which tools does it include?

Seven tools come with the Chronograph MCP server, the connector in the Claude marketplace for interacting with Chronograph data directly in Claude. Their exact names are:

- `query-help-center-documentation`
- `get-help-center-article`
- `top-exposures`
- `run-query`
- `entity-search`
- `commitment-history`
- `investment-metrics`

Two of the seven, `query-help-center-documentation` and `get-help-center-article`, have the help center in their names, and the server does offer access to Chronograph's help documentation. The other five are `top-exposures`, `run-query`, `entity-search`, `commitment-history` and `investment-metrics`. The marketplace listing says the server as a whole also lets users query portfolio data, analyze investments, search for entities and retrieve performance metrics.